The author of a tabletop-campaign assistant is curious which past game nights the memory cleanup is reading and what it is writing down, but a status word and a token count reveal neither.

A Claude Managed Agents dream (research preview on the Claude API), the job that reorganizes an agent's memory store, runs its pipeline in an underlying session. Once the dream is `running`, its `session_id` field (`sessionId` in Java, `sessionID` in PHP, `SessionID` in C# and Go) points at that session; the response to the create call shows it as `null`. Streaming the session's events shows in real time what the dream reads and writes.

Missing the live run loses nothing. When the dream reaches a terminal state (`completed`, `failed` or `canceled`), the session is archived rather than deleted, so the transcript remains available to read afterward.